**Organization-level memory disabling and existing data in Claude**

Disabling legacy memory at the organization level, which owners on Claude's Team and Enterprise plans can do, stops Claude from using memory but leaves stored data in place. The existing memory synthesis, Claude's summary of insights from chat history, is not deleted, and it continues to be part of data exports. If an owner re-enables memory later, Claude can use that synthesis again. Legacy memory remains in a small number of organizations.